`CLAUDE_CODE_ENABLE_FINE_GRAINED_TOOL_STREAMING` controls whether Claude Code streams tool inputs while Claude is generating them. When inputs don't stream, a long file write can look stuck. Streaming is the default on the Anthropic API with Claude Code v2.1.361 or later, and for some models on Amazon Bedrock and Google Cloud's Agent Platform. It defaults to off when an `ANTHROPIC_*BASE_URL` variable points at a gateway or proxy. A value of `0` opts out:

```bash
export CLAUDE_CODE_ENABLE_FINE_GRAINED_TOOL_STREAMING=0
claude
```